A hospital facilities coordinator types a short request about "the renovation" into her company search assistant, forgetting that three separate buildings are being renovated. Should the assistant pick one or ask her? The search-strategy skill in the enterprise-search plugin, found in the GitHub repository anthropics/knowledge-work-plugins, answers this for Claude: when a query is ambiguous, prefer asking one focused clarifying question over guessing.

The preference has limits. The skill tells Claude to ask only in two situations: when there are genuinely distinct interpretations that would produce very different results, or when the ambiguity would significantly affect which sources to search. Three unrelated renovation projects would return very different messages and documents, so the coordinator's request meets the first condition, and a single question about which building she means is the intended response.